**Q: How does the PR badge in Claude Code's footer get its data on Vertex? I always figured it shells out to `gh pr view`.**

It did until Claude Code 2.1.251 (August 28, 2026). That release changed the footer PR (pull request) badge to call the GitHub API directly instead of running `gh pr view`. The call went via one of three token sources: `gh auth token`, `GH_TOKEN`, or `GITHUB_TOKEN`. The change applied on Bedrock, Vertex, and Foundry, and also when telemetry is off, so your Vertex setup is among the cases it covered.